**`eval-audit-and-sweep` after the τ-bench smoke test**

`eval-audit-and-sweep` is the Claude Code skill supplied with Anthropic's "Picking the Right Model" workshop at the Code with Claude conference. It audits an LLM evaluation suite for reliability issues and sweeps it across models and inference parameters. For attendees who use τ-bench, Sierra's open-source benchmark for agentic tool use, the workshop's setup guide (`TAU_BENCH_SETUP.md`) places the skill right after the one-task smoke test. Once that test passes, the attendee opens Claude Code in the `tau2-bench` directory and asks it to run the skill.